**Q: Doesn't Esc close a Claude Code mod's pane? I hit it and the pane just stays there.**

Esc doesn't close it by default. While a mod's pane or band has keyboard focus, Esc hands the focus back to the prompt and leaves the pane open. It closes the pane as well only when the mod uses `closeOnEscape: true`.

To close a focused pane yourself, press Ctrl+X then X. That sequence works even while one of the pane's text fields has the focus. If you already pressed Esc and are back at the prompt, press Ctrl+X then Tab to focus the pane again, and then close it with Ctrl+X then X.